A developer building a warehouse inventory assistant wants the same agent files applied to a staging workspace and a production workspace. After switching to staging credentials, the sync is refused.

`ant apply`, the `ant` CLI command (version 1.30.0 or later) that manages Claude API resources from files, keeps a lockfile recording resource IDs plus the organization and workspace they live in. It refuses a lockfile whose organization or workspace doesn't match the credentials. By default it searches upward from the current directory, and here it found production's `claude-lock.json`.

He needs one lockfile for each organization or workspace. `--lock-file <path>` uses the given file instead of searching:

```bash
ant apply --lock-file staging/claude-lock.json .
```

The path shown is his own choice. Each run should pair a workspace's credentials with that workspace's lockfile, and both lockfiles get committed.